**`aquery` and `response.response` in LlamaIndex with Claude**

`aquery` is the asynchronous method used for every query in the Claude Cookbook's SubQuestionQueryEngine recipe (March 1, 2024), a Python notebook with Claude Opus 5.5 as the LLM. It is awaited the same way on the single-document engines, such as `lyft_engine` for Lyft's 2021 10-K, and on the `SubQuestionQueryEngine`. The answer text is in the `response` attribute of the returned object.

```python
from IPython.display import HTML, display

response = await lyft_engine.aquery(
    "What is the revenue of Lyft in 2021? Answer in millions with page reference"
)
display(HTML(f'<p style="font-size:20px">{response.response}</p>'))
```